# Line by Line: A Read-Only Claude Tag Bundle Script in Python

This short script only reads. It looks up Claude Tag Bundles, the named sets of access that Claude uses in Slack channels and workspaces.

```python
client = anthropic.Anthropic()

bundles = client.beta.organization.claude_tag.bundles.list()
for bundle in bundles:
    print(f"{bundle.id}: {bundle.display_name}")

bundle = client.beta.organization.claude_tag.bundles.retrieve(
    "capp_011CZkZjLP1cWxj5EtMmdgbq"
)
print(bundle.display_name)
```

**`anthropic.Anthropic()`** creates the client. The environment variable `ANTHROPIC_API_KEY` must hold an Enterprise Admin API key. Reading takes the `read:claude_tag` scope, and a script that makes changes needs `write:claude_tag`. The general Claude Tag API prerequisites apply too.

**`client.beta.organization.claude_tag.bundles`** is where the Python SDK keeps the Bundle methods. The Claude Tag API is a beta for Claude Enterprise organizations only, and its beta header is `experimental-claude-tag-2026-10-21`.

**`.list()`** requests the organization's Bundles. The results are paginated and ordered with the newest Bundle at the top.

**`for bundle in bundles`** walks the whole list. The loop pulls further pages on its own, so no paging code is needed. Each printed line pairs an ID beginning with `capp_` with a name.

**The listed objects** hold more than the two fields printed. Each one has `type` set to `"bundle"`, plus `id`, `display_name`, `description`, `instructions`, `created_at`, and `updated_at`.

**`.retrieve(...)`** is the second way to read. It takes a `capp_` ID and fetches that single Bundle.

Extending the script to attach Bundles adds one more requirement: the Slack channel or workspace must already be set up. The API has IDs only for channels and workspaces that are set up, and an attach call never performs that setup for a channel.